Detailed instructions that served an earlier model can work against Claude Fable 5. Imagine a skill (reusable agent instructions) that dictates each move of a code review: guidance that prescriptive can make the newer model's output worse. Compare results with the instruction in place against the model's default behavior, and if the default is better, consider deleting it. Anthropic lists this step among its Claude Fable 5 recommendations as refactoring existing prompts and skills.